**Q: New to this. What's the safe way in Python to parse the JSON that Claude returns for my schema?**

Check why the response ended before you parse. With the Claude Python SDK, pass your schema in `output_config`, and load the last text block only when `stop_reason` is `end_turn`. Any other value, such as `schema_enforcement_failed` on models later than Claude 5.5, means that you should treat the response as having no usable output.

```python
import json
import anthropic

client = anthropic.Anthropic()

response = client.messages.create(
    model="claude-opus-5-6",
    max_tokens=1024,
    messages=[
        {"role": "user", "content": "Extract the city: Maria is moving to Lisbon."}
    ],
    output_config={
        "format": {
            "type": "json_schema",
            "schema": {
                "type": "object",
                "properties": {"city": {"type": "string"}},
                "required": ["city"],
                "additionalProperties": False,
            },
        }
    },
)

if response.stop_reason == "end_turn":
    texts = [block.text for block in response.content if block.type == "text"]
    print(json.loads(texts[-1])["city"])
else:
    print(f"No usable output: {response.stop_reason}")
```

The filter collects only `text` blocks, and `texts[-1]` picks the final one.